**Did the user see anything this step?**

That question defines silence in Anthropic's beta Python example of prompting a quiet Claude agent for updates. The user saw something if `response.content` included a `text` block with content or a `thinking` block with content (a progress update, given `display: "updates"`). An empty block of either kind does not qualify, and neither does a tool call. The guards `case "text" if block.text:` and `case "thinking" if block.thinking:` make the check, and the answer is stored in a per-step flag, initially `False`, named `spoke`.